Two teammates compare screens. Lena's terminal accepts `/schedule`, while Omar types the same thing in his interactive Claude Code session and gets `Unknown command`. He has checked the spelling twice.

Claude Code shows that message when a `/` name matches no command in the current session, and there are three usual causes:

* A typo, such as `/hepl` for `/help`.
* A command that exists but whose requirement, such as platform, plan or authentication method, isn't met in this session. `/web-setup`, `/schedule` and `/auto-mode-setup` can behave this way.
* A command from a plugin or MCP server that isn't installed or connected in this session.

Omar's case fits the second cause, so he should look up the requirement for `/schedule`. Organization policy can look different: some commands answer with their own message when policy disables them, such as `Cloud sessions are disabled by your organization's policy`.